**I filtered my organization's Claude API rate limits by a model and got a 404. I expected an empty list. Is it because I used an alias?**

An alias is not the problem in itself: the optional `model` query parameter of the beta endpoint `GET /v1/organizations/rate_limits` accepts both full model names and aliases. When it matches, it narrows the response to the single entry that contains that model. A 404 comes back in two cases: the model is not found, or the model has no rate limits for your organization. Handle 404 in your client rather than checking for an empty `data` array, and check the spelling of the name you sent.